Is the SDK installed, and is the environment set up? Does the code follow correct usage patterns, and how does it structure imports and handle errors? Is it documented, and, for TypeScript, is it type safe? Those seven points are the checks applied to a Claude Agent SDK application by a set of verification agents. The agents come with Agent SDK Dev, the Claude Agent SDK Development Plugin on the Claude plugin marketplace.